A site coordinator needs to know who ships the study drug, who hands it out, and what happens to leftover boxes, and she is drafting the passage that says so. In the FDA Clinical Protocol Template from the clinical-trial-protocol skill in Anthropic's anthropics/healthcare repository, this belongs in Section 6.2.1, Acquisition and accountability. It asks how the study intervention and control product will be provided to the investigator. It also asks how and by whom the intervention will be distributed, including any participation of a drug repository or pharmacy, and what the plans are for disposing of expired product or returning unused product. The detail does not all have to sit in the protocol: it may go in a manual of procedures (MOP) or a separate standard operating procedure (SOP). She summarizes the chain in 6.2.1 and puts the step-by-step handling in the MOP.